**Q: Who actually runs these remote MCP servers? I pictured one central Anthropic service.**

Several different companies have deployed their own. Each remote MCP server provides remote access to services and tools through the MCP protocol, and developers on Claude Platform reach them with the Anthropic MCP connector API. Anthropic supplies the connector, while the example servers in its documentation are third-party services that it does not own, operate, or endorse.

That split has two practical effects. Connection instructions are server-specific and come from the company behind each server. Trust is also decided server by server: users should connect only to remote MCP servers they trust, after reviewing each one's security practices and terms.